**Standard Input, Standard Output and Standard Error in the `ant` CLI**

Shell programs communicate through three streams, and `ant`, the command-line client for the Claude API, gives each one a distinct job.

**Standard input** can carry a JSON or YAML request body, or it can carry a credential. `--api-key-stdin` reads an API key from it, and `--auth-token-stdin` reads a bearer token. Either flag takes everything on the stream, so a command that uses one of them must describe its request body with flags.

**Standard output** carries the result, and its destination changes two defaults. The first is format. List and retrieve commands open the interactive explorer, a browsing interface, on a terminal and print indented JSON into a pipe. Create and modify commands default to `auto`, which is indented JSON. An explicit `--format` settles the matter in every case. The second default is color, which appears only when standard output is a terminal. `--color` and `--no-color` switch it on or off and override `NO_COLOR`, but `FORCE_COLOR` is not overridden by either.

**Standard error** carries diagnostics. The `--debug` flag sends the full HTTP request and response there:

```bash
ant models retrieve --model-id claude-opus-5-6 --debug 2> trace.log
```

Standard error also receives the report when a `--transform` expression (a GJSON path that reshapes output) matches nothing in a response body. In that case `ant` writes an error and the body to stderr, writes nothing to stdout, and exits with code 1. This applies to single-resource commands and to lists run with `--format raw`. An unmatched item in an ordinary list or stream simply prints in full, without a failure.